**Troubleshooting: some Claude turns have no thinking, or answers seem shallow**

*Symptom 1: with adaptive thinking on the Claude API, one turn includes thinking and the next does not.*

This is expected. Thinking is the work Claude does before answering, and under adaptive thinking Claude determines separately for each request whether to do it. A single conversation can mix turns with thinking and turns without it, so application code should not assume every turn has a thinking block.

Check what the turn asked for. A lookup or a short label gains little from thinking, and Claude thinks little about such requests. Math, coding, analysis and agent work, where the answer depends on steps, benefit most.

Check effort too. Effort sets how many tokens Claude spends on the whole response, which includes how often it thinks and how deeply. Claude Fable 5.2, for example, thinks ahead of almost every reply when effort is `high` or above.

*Symptom 2: answers to multistep problems lack depth.*

Adding "think step by step" to the prompt is not the first fix. Thinking already does that work, so begin without the instruction. Then try these in order:

1. Raise effort.
2. If the answers are still shallow, steer thinking from the prompt.

*Symptom 3: the answer is missing a fact, even after long thinking.*

More thinking will not supply it. Thinking adds no facts that Claude lacks, which is one reason it does not improve every answer.